**Is there a realistic worked example of context compaction, or only toy chats?**

The Claude Cookbook's November 24, 2025 recipe on automatic context compaction builds a customer service agent with the Anthropic Python SDK and `claude-sonnet-4-6`. The agent processes a queue of support tickets with seven tools:

- `get_next_ticket` retrieves the next unprocessed ticket.
- `classify_ticket` labels it billing, technical, account, product or shipping.
- `search_knowledge_base` finds relevant help articles and solutions.
- `set_priority` assigns low, medium, high or urgent.
- `route_to_team` sends it to the appropriate support team.
- `draft_response` creates the customer-facing reply.
- `mark_complete` finalizes the ticket.

Ticket after ticket, the results of these calls fill the conversation history. Compaction addresses this by replacing the history with a summary once token usage passes a threshold.